Claude does not recalculate amounts itself when it answers questions about one accounting platform's data, according to that platform's connector listing on claude.com. The reason given is that the figures are computed server-side and drawn directly from the platform's own ledger. The listing's wording is "Figures come straight from Pennylane's ledger, computed server-side," and the product it describes is the Pennylane connector for Claude.